Fear of getting stuck is why owners steer clear of spreadsheet systems, according to Anthropic's Small Business plugin. To answer it, the sample wording Claude is given for introducing a Sheets-based CRM ends on the point that the sheet exports cleanly should the owner move to a real CRM. Claude is also told not to frame the sheet as a step down, since most such owners have until then kept their deal pipeline only in their heads. This guidance covers the lightweight CRM in the crm-autopilot skill.